A 404 error follows any attempt to continue a Claude message thread from the response that hit the threshold compaction trigger (beta header `compact-2026-01-12`). The API keeps neither that response nor the messages sent with the request. Such a response is identified by its `compaction` block, possibly alongside blocks from server tools. The block carries the summary, or `null` content when none was written. When the summary is written, the response ends with `stop_reason` set to `"compaction"`.